Custom Skills on claude.ai are uploaded as zip files. A custom Skill is an Agent Skill you build yourself, with a `SKILL.md` file of instructions and any optional resources. On claude.ai, the feature is available on the Pro, Max, Ultra, Team and Enterprise plans, and code execution must be enabled.